**I'm new to prompt caching and see "5m" and "1h" on the Claude Opus 4.7 price list. Do those cost the same? And is reading from the cache free?**

They are two cache durations with two different write prices, and reads are cheap but not free. On Claude Opus 4.7, prices per million tokens (MTok) are:

- 5-minute cache write: $6.25 / MTok
- 1-hour cache write: $10 / MTok
- Cache read: $0.50 / MTok

For comparison, base input on Claude Opus 4.7 is $5 / MTok. Either kind of write therefore costs more than ordinary input, with the 1-hour write at double the base rate, while a read costs one tenth of it. These figures belong to Claude Opus 4.7; the cache read rate differs on some other Claude models.